**Storing a token and its expiry for a sandboxed client**

A client in an agent sandbox is given the Linked billing customer's token, such as `sk-ant-oat01-...`, and its expiry time as Unix seconds, such as `1793635200`. Under the Claude Platform OAuth beta, these go in `access_token` and `expires_at`, and a third field, `type`, carries `"oauth_token"`:

```json
{"type": "oauth_token", "access_token": "sk-ant-oat01-...", "expires_at": 1793635200}
```

The configuration directory that contains `configs` also gets a sibling folder called `credentials`, and this JSON is saved there as `credentials/customer.json`.